**`client.Messages.New` against Amazon Bedrock (Go)**

`client.Messages.New` in Anthropic's Go SDK takes a context and an `anthropic.MessageNewParams`, and returns a message and an error. It reaches Claude on Amazon Bedrock when the client was built with `bedrock.WithLoadDefaultConfig`, which uses the default AWS credential provider chain. Read the reply from `message.Content`.

```go
client := anthropic.NewClient(
	bedrock.WithLoadDefaultConfig(context.Background()),
)

message, err := client.Messages.New(context.Background(), anthropic.MessageNewParams{
	Model:     "global.anthropic.claude-opus-4-6-v1",
	MaxTokens: 256,
	Messages: []anthropic.MessageParam{
		anthropic.NewUserMessage(anthropic.NewTextBlock("Hello, world")),
	},
})
if err != nil {
	panic(err)
}
fmt.Println(message.Content)
```

For Claude Opus 4.6, used here, pin an SDK version that predates the `2026-10-21` API default. Bedrock can answer that version with a 400 error for models numbered 4.6 or lower.